Jamal, a new marketing contractor, clicks a link to a campaign brief and finds that his account can't open it. Minutes later he asks Claude about the brief in the team's Slack channel and receives a summary. He wonders how Claude got in.

The channel has a Claude Tag connector, which is a connection an admin attached to the channel. It uses the account the admin set up for Claude in that service, so Jamal's own permissions aren't the limit. If a Claude Tag connector in the channel can open a document that a user's account can't, Claude can still read and summarize it in that channel when the user asks.

Personal connectors, added to a user's own claude.ai account, work differently and reach only what that user's account reaches. Admins are the ones who limit what a channel can reach.